A museum's audio-guide script writer was tuned on Claude 4.6, served through Amazon Bedrock, and the developer rewriting it in Rust wants to stay on that model. His first idea is to lock `Cargo.toml` to an earlier SDK version that matches the model's generation.

No such version exists. The official Claude API Rust SDK (in beta) begins at `anthropic` 0.1.0, and the 0.0.x versions are a community crate with a different interface. For Claude 4.6 and earlier on Bedrock, keep the current release and set the `anthropic-version` header on the call. The value depends on which module in `anthropic::platforms` the client comes from.

The value to add to the call on Bedrock:

```rust
.header("anthropic-version", "bedrock-2023-05-31")
```

When the client comes from the `bedrock_mantle` module, use this instead:

```rust
.header("anthropic-version", "2023-06-01")
```